Turning on dynamic workflows works the same whether a Claude Managed Agents (beta) agent is created in code or defined in a file. In Python, the setting is an argument to `client.beta.agents.create`: `multiagent={"type": "multiagent_20261001", "workflows": {"type": "enabled"}}`. In a file-based definition the members and values stay identical and only the location differs. For an agent file applied with `ant apply`, that location is the file's YAML frontmatter, under `multiagent`.